The Allium connector for Claude includes tools for dashboards and for query schedules. Its Claude marketplace listing, which says users can build dashboards and schedule refreshes of blockchain data, names three dashboard tools and two schedule tools.

Dashboards:
```
read_dashboard
search_dashboards
delete_dashboard
```

Schedules:
```
list_query_schedules
delete_query_schedules
```

All five appear in the tool list of 24 that the listing publishes for Allium.